**I'm writing a parser for the reply. What JSON comes back after removing a service account from a workspace?**

A successful call to the Claude API's Remove Workspace From Service Account endpoint returns an object with three fields:

```json
{
  "service_account_id": "service_account_id",
  "type": "service_account_workspace_member_deleted",
  "workspace_id": "workspace_id"
}
```

The `type` field is `"service_account_workspace_member_deleted"`. The two ID values above are placeholders. In a real response, `service_account_id` holds the tagged service account ID (`svac_...`) and `workspace_id` holds the tagged workspace ID (`wrkspc_...`), each as named in your delete request. Don't treat a 200 response as proof of a change, because removal is idempotent and a DELETE against the implicit default-workspace membership is a no-op.